**What a prompt evaluation workflow does**

A prompt evaluation (eval) workflow improves prompts for Claude systematically, using objective measurement. Sample inputs are run through the prompt, a grader scores Claude's responses, and the scores show how well the prompt performs. This approach takes the guesswork out of prompt improvement. It is needed because a freshly drafted prompt is an unknown: its author cannot tell whether it is effective until it has been evaluated objectively.